Hoping to track only the weekly board call, a club treasurer who dabbles in code hooks up Zoom events and is puzzled when notices pour in for every committee meeting the club holds.

Nothing is broken. The Zoom plugin for Claude's guide "Retrieve Meeting Details and Subscribe to Events" labels "Subscribe to Events for a Specific Meeting" a misconception. Most Zoom event systems are account-level rather than meeting-specific, so someone who thinks they subscribed to meeting 123456789 actually receives events for all meetings in the account. One subscription covers them all.

The guide's solution is to filter events by meeting ID in the handler code. The treasurer's handler compares each event's meeting ID with that of the board call and ignores the rest. Webhooks and WebSockets both work this way; the Meeting SDK and RTMS are the meeting-specific exceptions the guide lists.